One million input tokens plus one million output tokens come to $60 USD in fast mode on Claude Opus 5, made up of $10 for input and $50 for output. The same volume comes to $96 USD at rates of $16 for input and $80 for output. Those higher rates are the fast mode prices of Claude Fable 5.2, and on the Claude API they are also the fast mode prices of Claude Mythos 5.2.